# Checklist: reporting a Claude apps gateway problem

Claude apps gateway problems fall into three groups, and each group calls for different evidence.

**The gateway itself misbehaves.** Collect four things:

1. The gateway's stderr for the window in which the problem occurred.
2. `gateway.yaml`, the configuration file read at boot, with secrets redacted.
3. The gateway version, which you can read on the landing page at `/` or in the `x-cc-gateway-version` response header on `/managed/settings`.
4. A description of recent changes.

**A developer cannot log in.** The developer starts Claude Code with a debug file and reproduces the failure:

```bash
claude --debug-file ./claude-debug.txt
```

Send that file together with the gateway's audit log for the same window.

**A model request fails.** State which model was requested and which upstreams are configured, and include the audit log for that request.

**Redact before posting publicly.** Stderr carries the audit event stream, and the audit log records developer identities. The debug file records output from hooks and MCP servers on the developer's machine. Read through each one and remove sensitive content before it appears in a public issue.

**Choose a channel.** Questions, feedback and problem reports can go to Claude Code support or to an issue on the Claude Code GitHub repository at `github.com/anthropics/claude-code/issues`. Your Anthropic account team is a third option.